Requests from Claude Code to Bedrock pass through a proxy that Arjun's infrastructure team configured to accept only a fixed list of headers. Right after developers updated, the proxy began rejecting their traffic.

Claude Code 2.1.347 (December 14, 2026) changed requests to Bedrock, Google Cloud and the Claude apps gateway so that they carry one more beta header. A proxy with a strict list may refuse the unfamiliar one. Arjun has two remedies. He can reconfigure the proxy to let the header through, or he can have Claude Code drop the beta headers with an environment variable:

```
CLAUDE_CODE_DISABLE_EXPERIMENTAL_BETAS=1
```

The variable drops all of the beta headers, and it cannot single out the new one. Teams on Google Cloud or the Claude apps gateway with a similar proxy have the same two choices.